Claude Opus 5.5 in Claude Cowork, asked to adapt a textbook page into leveled materials, reads the page, including its diagram and any sidebar text, and returns a set of files. These are the slide deck, each reading handout as its own .docx file, and the exit ticket, a short worksheet that checks the standard. Every item is mapped to the standard the user named. A short note accompanies the files, listing the vocabulary simplified at each level and anything from the page that didn't fit.